The Safety Case response file, which reports your team's findings to Anthropic in Enterprise Frontier Safeguards (beta), has four required fields. `schema_version` accepts only the number `1`. `case_id` is the Safety Case's `id`. `submitted_at` is the time you respond, in ISO 8601 with an offset such as `Z`. `determination` is `violation` or `no_violation` for the Safety Case as a whole. Two more fields are allowed, `policy_categories` and `verdicts`, and any other field makes the file invalid.